Four home-made functions called `read_page`, `new_page`, `fix_text` and `add_lines` power a cycling club's route-guide wiki, and the volunteer who wrote them wonders whether Claude already has an equivalent.

It does: the Claude API text editor tool, declared as `{"type": "text_editor_20250728", "name": "str_replace_based_edit_tool"}`. When Claude calls it, the `tool_use` block holds the action in `tool_use.input.command`, which is one of four values:

| `command` | What the handler does |
|---|---|
| `view` | returns file contents or a directory listing |
| `create` | writes a file or overwrites it |
| `str_replace` | replaces exactly one occurrence of a string |
| `insert` | adds text after a given line |

The volunteer's code still does the work, so the old function bodies can sit behind a dispatch on `command`. All four commands carry a `path`. It is untrusted model output and must be confirmed as inside the project root before anything runs.